A theater's box-office agent on Claude Fable 5.2 stalls on ordinary jobs such as updating showtimes. Its instruction files have collected cautious rules over many sessions, and four cleanups can loosen them.

1. **Delete obsolete notes.** An old memory entry like "never retry" keeps being followed until it is removed.
2. **List the steps that need no approval.** Asking the model to act more freely is too vague; name the routine steps it may take alone.
3. **Check validation steps.** "Stop and review at the first error" can block autonomous work, so remove or narrow stopping conditions that aren't needed.
4. **State exceptions.** Claude Fable 5.2 treats "never" as absolute, so "ask for approval before deleting files" works where "never delete files" forbids too much.

Apply the edits to new conversations only. Risky or irreversible actions still pass through the developer's own confirmation step.